**Memo to a new teammate: the skeleton of our Python browser driver**

You asked where the browser code starts. Claude's browser use tool needs a driver, the class that operates the browser, and ours extends `BetaAbstractBrowserToolset20260801`. That base class is in beta in Anthropic's Python and TypeScript SDKs. The constructor keeps a `backend`, our wrapper around the automation library, and forwards the toolset options to the base class.

```python
from anthropic.tools.browser import (
    BetaAbstractBrowserToolset20260801,
    BetaBrowserNavigateResult,
    BetaToolsetCallContext,
)
from anthropic.types.beta import BetaBrowserNavigateInput


class MyBrowser(BetaAbstractBrowserToolset20260801):
    def __init__(self, backend, **options):
        super().__init__(**options)
        self.backend = backend

    def navigate(
        self, context: BetaToolsetCallContext, input: BetaBrowserNavigateInput
    ) -> BetaBrowserNavigateResult:
        page = self.backend.goto(input.url, input.tab_id)
        return BetaBrowserNavigateResult(
            url=page.url, status=page.status, title=page.title
        )

    def close(self) -> None:
        super().close()
        if not self.backend.closed:
            self.backend.close()
```

I trimmed `screenshot`, `left_click` and the required `_browser_state` report from this copy.

Three modules supply the names. The base class and its result, state and context types come from `anthropic.tools.browser`. Input types, such as `BetaBrowserLeftClickInput`, come from `anthropic.types.beta`. When you write the URL policy, take `ToolError` from `anthropic.tools`.

Notice that nothing is `async`. These are ordinary synchronous methods, paired with the `Anthropic()` client. The TypeScript counterpart marks its action members `protected override async` and writes `override async close(): Promise<void>`.

In `navigate`, expect four kinds of `input.url`: `"back"`, `"forward"`, `"reload"`, or a URL that our policy allowed. The backend's `goto` has to deal with each, and the result reports the page's URL, status and title.

Please leave the order inside `close` alone. The base class closes first, so no call is still using the browser when the backend shuts down.